Claude 4 and later models make parallel tool calls by default. A parallel tool call means that one assistant response in the Claude API holds several `tool_use` blocks instead of a single one. These models do this whenever a request benefits from more than one tool, without special configuration. Prompting still matters: for all Claude models, targeted instructions can raise the likelihood that calls are issued together.